Prefix surgery is the Tier 4 name for cost-saving cuts to history a Claude API harness has already sent: snipping, pruning old tool results, or removing content after a cache breakpoint. On preserved-thinking models such as Claude Fable 5.1, each cut breaks the match between later `thinking` blocks and the conversation, and no workaround exists, so the practice has to stop. One exception holds: a secret, personal data or injected text should still be removed.